**So I've been using MCP tool hooks in Claude Code and really like them. I pointed one at the Setup event to prepare things before a CI run, and it never gets called. Is my matcher wrong?**

The matcher probably isn't the cause, because the hook type alone explains it. A `type: "mcp_tool"` hook, one that calls an MCP tool, is always skipped on the `Setup` event. Only `type: "command"` hooks, which run a shell command, execute on `Setup`. That rule also excludes Claude Code's other hook kinds, such as HTTP endpoints and LLM prompts. Move the preparation logic into a shell script and register that script as a `type: "command"` hook.